**Q: What's inside a single cell of a tabular review, field by field?**

Each cell returned under the tabular-review skill of the corporate-legal plugin (Anthropic's claude-for-legal repository) has the shape `{value, state, quote, location}`. `value` is the typed answer, and it is null if `state` is not `answered`. `state` is one of `answered | not_present | unclear | needs_review`. `quote` is the verbatim supporting text, and `location` is where that quote lives, such as a section number, heading or page. The quote must be exact, with no paraphrase and no ellipsis inside a sentence. If the sub-agent reviewing the document cuts a quote, it has to cut at sentence boundaries and mark the cut.